claude.ai/customize/plugins is where you add a plugin to your claude.ai account so that it can be used in a Claude Code cloud session. You can pick a listed plugin, add a marketplace, or upload a plugin, and then you start a new session. On Team and Enterprise plans, an Owner controls which of those options you can use. Cloud sessions don't get plugins you installed on your computer at user or local scope.